To change the branding of a Zoom webinar through the API, an integration uses scopes that differ by asset and by action. For name tags and for removing virtual backgrounds, the granular-scopes reference in the Zoom plugin (Anthropic's knowledge-work-plugins repository) gives these base OAuth scopes, each of which is listed with `:admin` and `:master` suffixes as well:

```
Create name tag              webinar:write:branding_name_tag
Update name tag              webinar:update:branding_name_tag
Delete name tag              webinar:delete:branding_name_tag
Delete virtual backgrounds   webinar:delete:branding_virtual_background
```